**I want to greet people by name and know how recently they logged in to Claude. Which ID token claims cover that?**

Use `name` and `auth_time`. In signing in with Claude, a Beta Service, `name` is the full name on the person's Claude account. It's present only when your authorization request includes the `profile` scope and the account has a name, so keep a fallback greeting. `auth_time` is the time the person last authenticated to Claude. An ID token from a refresh doesn't have it.

You may also see `nonce`, which repeats the value that you sent in the authorization request. It's absent if you sent none. If you send one, check it at sign-in.